**`xcodebuild -downloadPlatform iOS`**

This command is one of two manual fixes for the "no simulators were found" message in the iOS Simulator pane of Claude Code Desktop, a public beta feature on macOS. The message appears when Xcode is installed without any iOS simulators to list, and the command installs the missing piece:

```bash
xcodebuild -downloadPlatform iOS
```

The other manual option is to download the iOS simulator runtime from Xcode's settings.